**How the new unified Claude experience handles a conversation**

The new unified Claude experience is an Enterprise plan feature that joins chat and Cowork, the mode in which Claude does agentic work, on web, desktop, and mobile. Admin settings list it as Chat and Cowork unified. It isn't available yet for organizations that use zero data retention (ZDR), the HIPAA-ready configuration, or customer-managed encryption keys (CMEK).

*One starting point.* Members no longer pick chat or Cowork before they begin, because every conversation opens as a chat. Once a task calls for running code or working with files, Claude carries the same conversation into a Cowork cloud session, an isolated sandbox that Anthropic manages, and brings the finished work back for review. The member is not asked to switch modes.

*The sandbox.* A conversation that needs an isolated environment for a longer task receives a virtual machine of its own. After a few minutes of idle time, the machine is stopped and its disk is saved as an encrypted snapshot. The environment has a fixed lifetime: it expires 30 days after it was created, a period counted from creation and not from last use.

*The record.* The conversation is what stays on record. Chat history, sharing, export, the Compliance API, and the organization's data retention setting all work from it.

*Devices.* Work follows the member from one device to another. A task begun in the Claude desktop app can be picked up later on web or on mobile.